**Q: Which fields hold the meeting number, password and tokens in the without-login join parameters of the Zoom Meeting SDK for Windows?**

The structure is `JoinParam4WithoutLogin`, as shown in the Windows reference of the partner-built Zoom plugin in Anthropic's knowledge-work-plugins repository. The meeting number goes in `meetingNumber`, a `UINT64`. The text fields are all `const wchar_t*`: `userName` is the display name, `psw` is the meeting password, `vanityID` is the personal link name and `userZAK` is the Zoom Access Key. The app privilege token for raw data goes in `app_privilege_token`.

```cpp
UINT64 meetingNumber;               // Meeting number
const wchar_t* userName;            // Display name
const wchar_t* psw;                 // Meeting password
const wchar_t* vanityID;            // Personal link name
const wchar_t* customer_key;        // Customer key
const wchar_t* webinarToken;        // Webinar token
const wchar_t* userZAK;             // Zoom Access Key
const wchar_t* app_privilege_token; // App privilege token (for raw data)
const wchar_t* onBehalfToken;       // On behalf token
```